# Decision guide: which Claude Approvals classifier fits the question?

Rules in Claude Approvals (public beta on Team and Enterprise plans) can decide from paths, from facts about the pull request, and from classifiers. A classifier is for questions that paths and facts can't express. Match your question to one of these cases.

**"Did Code Review pass?"** Use the prebuilt `claude/code_review`, which answers `pass` or `fail`. To tie the rule to a particular review level, set the input in parentheses after the name. Code Review's `level` accepts `quick`, `standard`, or `deep`:

```yaml
if: "claude/code_review(level=deep) = pass"
```

**"Someone pushed after the approval. How much changed?"** Use the prebuilt `claude/diff`. It measures the change since an approval or an earlier answer and returns `trivial`, `same_intent`, or `different`. Its condition goes under `reuse`, which determines what still counts following a push.

**"We have a question of our own."** Write a custom classifier: you supply the question about the pull request, and a Claude model supplies the answer. Test it on past pull requests to see how it answers before you merge it. Each run that calls a model is billed to the organization's usage credits.

A custom classifier brings one more choice, the `model` key in its `def.yml`. Two kinds of value are accepted: a lower-case family name such as `opus` or `sonnet`, or the exact Claude API ID of a generally available model. Whichever you choose has to support auto mode, and these runs are subject to your organization's list of allowed models.